**We sell on Shopify and Amazon and advertise on Meta. Am I right that the Finaloop plugin for Claude can pull from all three?**

Yes, going by its Claude marketplace listing, all three are covered. The listing says Finaloop connects 1,000+ sources, and it names Shopify, Amazon, Stripe, Meta and Google, along with banks, payroll and inventory. The stated purpose is to let you run your business from a Claude conversation on what the listing calls "accrual-grade accounting data." Both the count of 1,000+ and the description of the data's quality are claims made in Finaloop's listing.